**There's nobody at a keyboard in a CI job. How do I tell Claude Code what to do from `.gitlab-ci.yml`?**

Use the `-p` flag, which supplies the instructions inline as part of the command. In Claude Code for GitLab CI/CD (beta), the call goes in the job's `script` section:

```yaml
script:
  - claude -p "Review this MR"
```

The quoted text after `-p` is the instruction Claude works from during that run, so write it to describe the task for that particular job. Because exact flags may vary by version of `@anthropic-ai/claude-code`, run `claude --help` in the job if you want to confirm which options your installed version supports.